"I type @ and nothing from my Drive shows up," a recruiter tells the help desk. The technician confirms that `mcpFileMentionsEnabled` is `true`. That key, in Claude Desktop on 3P 20.12914.0 or later, lets users pick files from their own Google Drive or Box by typing @ in a chat or a task.

Two other settings in the managed configuration can leave the list empty even with the key on:

- No file is listed while `mcpPersistentAlwaysAllowEnabled` is `false`.
- No file is listed where `toolPolicy`, which sets each tool of a managed MCP server to `allow`, `ask`, or `blocked`, has the Google Drive or Box server's search tool at `ask` or `blocked`.

The technician checks both. Files can appear only when the first key isn't `false` and the search tool has neither of those two rules.